**Troubleshooting: a cheaper Claude tier fails the eval after a migration**

*Symptom.* You are moving an app from an older Claude model and prompt to a current model, and searching model tiers and effort settings for the cheapest configuration that meets a pre-registered quality floor. A new-generation tier passes at low effort. You step down one tier, still at low effort, and it fails.

*A cause to rule out.* Prompt cruft, meaning leftover material in the prompt that survived the migration, can produce a false fail on a cheaper tier. This happened in a measured migration on an ordinary-workload eval. The lower tier at low effort missed the floor while the cruft was present.

*What fixed it.* The same cell was probed again after the prompt was clean, and it passed. With a clean prompt, a replay of that search reaches the eventual winner in only two cells: the low-effort entry cell, which passes, and the low-effort cell one tier down, which passes as well. A fail recorded under the old prompt therefore deserves a re-probe once cleanup is done.

*What to do after the rescue.* Keep descending. The search procedure steps down a tier on every pass, so a rescued lower tier becomes the incumbent (the passing configuration whose cost others must beat) and the next tier further down is the following probe, provided its projected cost is below the incumbent's. The real program behind this measured migration left that deeper tier untested.

These results come from one measured eval and indicate the shape to expect. Re-measure on your own eval.